An error code from a hosted Model Context Protocol (MCP) server doesn't mean the server is down. Because many MCP endpoints respond only to POST, a working server may return `404` or `405` to a reachability test. Getting `401` or `403` likewise shows a running server, one that wants you to authenticate: sign in through the browser, or give token-based servers such as GitHub's their token with `--header "Authorization: Bearer <token>"` on `claude mcp add`. Silence points to the URL or the network. The test that yields these results when Claude Code can't connect is `curl -I` on the server's URL.